**The Rill plugin: an introduction**

Among the plugins in the Claude marketplace is Rill, which supplies skills for developing and querying projects in the Rill business intelligence platform. Understanding what the plugin teaches an agent starts with how Rill projects are put together.

The plugin's listing describes Rill as a code-first business intelligence (BI) tool. A project consists of resources written in YAML and SQL, and those resources are organized as a declarative DAG, short for directed acyclic graph, a structure of one-way links that never loop back on themselves.

Six resource types are named in the listing: models, metrics views, canvas dashboards, explore dashboards, connectors and themes. The listing says the plugin gives an agent deep knowledge of these types. With that knowledge, the agent can take either of two starting points: it can build a Rill project from scratch and iterate on it, or it can modify a project that already exists.

This knowledge is packaged as eight specialized skills, which together cover the full Rill development workflow. They are named `rill-development`, `rill-model`, `rill-metrics-view`, `rill-explore`, `rill-canvas`, `rill-connector`, `rill-rillyaml` and `rill-theme`. Six of the names line up with the six resource types. The other two, `rill-development` and `rill-rillyaml`, concern the project as a whole.